**Q: Our weekly meetings are always in one language and we feed the Zoom RTMS transcripts into another processing step. My sense is that we should turn language detection off. Does that hold up?**

Yes, your case matches the advice in the RTMS connection reference of the partner-built Zoom Plugin for Claude. The setting is `enable_lid`, short for Language Identification, and it goes under `media_params.transcript` in the transcript media handshake. With `enable_lid: false`, the transcript stays locked to the language given in `src_language` instead of auto-switching.

The reference recommends `enable_lid: false` in three situations: when the meeting should stay on a known language, when language switching is undesirable, and when you want more predictable downstream transcript processing. A single-language meeting that feeds a processing step meets the first and third.